An `out` variable delivers the words of Claude's answer to a C# program. While a `foreach` loop visits each content block in `message.Content` (the pieces of a Claude API reply), one call decides whether the block is text and fills in `textBlock` if it is. The program then writes `textBlock.Text` to the console. The Anthropic C# SDK method that does this is named `TryPickText`.

```csharp
foreach (var block in message.Content)
{
    if (block.TryPickText(out var textBlock)) { Console.WriteLine(textBlock.Text); }
}
```